**Getting a member-made plugin into the organization's library**

A member on a Claude Team or Enterprise plan who has made a plugin can offer it to the organization's library instead of sharing it with specific people. Whether this is possible, and whether a reviewer must approve the request first, depends on the Publishing setting under Policy in Organization settings, which Owners control (as do Enterprise members whose custom role includes managing the organization's libraries). When publishing is permitted, the member opens the plugin's page and selects Publish to org.